Mei built an MCP (Model Context Protocol) client by reading up on OAuth 2.1 alone. When customers connect it to their company login systems, some sessions last and others end early, and she cannot see why the same code gives different results.

SEP-2207, an MCP proposal created on 2026-02-04, describes the background. MCP's authorization mechanism is based on OAuth 2.1, yet many real-world deployments use Authorization Servers that also implement OpenID Connect (OIDC). A key difference between pure OAuth and OIDC is how refresh tokens are handled: pure OAuth 2.1 offers no standard way to ask for one, while OIDC provides the `offline_access` scope for an explicit request. Mei should check which kind of server each customer runs. The proposal is Final and kept as a historical record, so the current MCP specification governs requirements.